**I assumed anything touching credential vaults in Claude Managed Agents would count as admin activity and always be logged. Is that right for the Anthropic managed offering on Google Cloud?**

No. On Claude Models on Google Cloud (Anthropic managed), routes for Claude Managed Agents resources such as credential vaults fall under Data Access logs, which are off by default.

Every API route belongs to one of two Cloud Audit Logs types:

- **Data Access logs** cover most routes, including messages, batches, files, skills, models, and Claude Managed Agents resources. Nothing is recorded for these until you turn the logs on.
- **Admin Activity logs** are always on. They cover the encryption key routes and some other organization-level routes that the IAM permissions page doesn't list.